A stop, such as a refusal, a `billing_error`, or the tool use limit, usually leaves the agent's scripts open in a Claude Managed Agents (beta) session with async tools. Those scripts continue with no time limit, the thread stays `running` while they work, and runtime accrues until they finish or you interrupt the agent. The budget is a partial exception, because the server ends some scripts itself at the cap. A separate set of errors aren't stops: at those, the server ends the thread's scripts and closes their calls by writing results with `is_error` set to `true`.